**Hover markers that reveal an answer's sources**

Picture an answer on screen with small markers beside its claims. A user moves the pointer over one and sees where that information originated. From there the user can confirm that the answer rests on real source material, compare it with the original document and grasp the surrounding context. Developers build this kind of interface themselves, using the data that the Claude API returns when the citations feature is enabled on a document.